**TAMKO gave Claude a company-wide knowledge base. Doesn't that mean any employee can pull up any plant data or document through Claude?**

No. CEO David Humphreys described the setup at TAMKO Building Products as "secure by design," meaning Claude can only see what the employee using it can already see. An employee asking Claude a question does not gain access beyond their own. The knowledge base itself is large: it is a single one spanning every TAMKO plant, with about 350,000 sensor tags and 47,000 documents. It sits behind the connections TAMKO built between Claude and systems such as SAP, Salesforce and SharePoint.